**Worked example: a litigation team drafts a brief with Claude**

Suppose a litigation team wants help from intake through brief drafting, using the tools in Anthropic's legal industry release.

The team begins with Litigation Legal, one of Anthropic's 12 practice-area plugins. Like the other eleven, it opens with a short setup interview. The lawyers describe their playbook, escalation chain, risk calibration, and house style so that the answers are tailored to them.

Next comes the matter itself. The plugin manages intake and adds the case to portfolio tracking. As the dispute develops, the team uses it for a legal hold, a demand letter, subpoena triage, a chronology, deposition preparation, and a privilege log, and finally for drafting the brief.

Research arrives through MCP connectors, which link Claude to outside systems. With the Free Law Project connector, Claude draws on CourtListener, which holds millions of US court opinions along with PACER dockets, judge profiles, oral arguments, and citation data. With Descrybe, a set of research tools for primary law, the team searches cases by concept or citation and finds the authorities that cite them. Before the brief is final, Descrybe is used again to check the treatment status of each case and to verify quoted language.

A team that works in Thomson Reuters' CoCounsel Legal can connect Claude to that system as well. Thomson Reuters had shown CoCounsel rebuilt on the Claude Agent SDK at Anthropic's Briefing: Enterprise Agents in February, and the new connector made the integration run in both directions. According to Anthropic, Harvey, Solve Intelligence, and others were doing the same.